A cooking school streams classes next to a recipe card, and its web developer finds that the video needs a specific size. She also wants students to be able to resize it.

In Component View, the Zoom Meeting SDK mode that embeds a meeting in a page element, these settings go in a `customize` object passed to `client.init()`. The Zoom plugin's Embed Meetings guide, in Anthropic's knowledge-work-plugins repository, shows `video` accepting `isResizable`, `viewSizes` (a width and height for `default` and for `ribbon`) and `popper.disableDraggable`. The guide labels `activeStateEnabledMode: { enabled: true }` as active speaker view.

```javascript
await client.init({
  zoomAppRoot: document.getElementById('meetingSDKElement'),
  customize: {
    video: {
      isResizable: true,
      viewSizes: {
        default: { width: 1000, height: 600 },
        ribbon: { width: 300, height: 700 }
      },
      popper: { disableDraggable: false }
    },
    activeStateEnabledMode: { enabled: true }
  }
});
```

`activeStateEnabledMode` sits directly under `customize`, beside `video`.